The owner of a small accounting practice plans to publish a free offer to attract new clients. He has two questions. Where will he see who responded and who is most worth calling? And will he have to arrange somewhere to put the thing online, under his own look and web address?

The Productised plugin's listing in the Claude marketplace speaks to both. Productised is a plugin for creating and managing AI-powered lead magnets, the free offers that draw in prospective customers. According to the listing, users can review submissions, surface their hottest leads and track analytics, "all from your Claude conversation." That covers his first question: the follow-up checks take place in the chat.

On the second question, the listing states: "Custom branding, hosting, and domains included." After adding Productised to Claude, he would look at responses, leads and analytics there.